Turning Claude Tag off by default in Slack takes four steps, done once after Claude is on in the approved channels:

1. If Claude Tag read-only mode is on, ask an organization owner to turn it off.
2. Ask the owner to turn off **Enable Claude Tag in Slack** on the **Slack** page of Claude Tag settings in claude.ai.
3. Ask the owner to turn on read-only mode, so people can't turn Claude on by hand.
4. Audit every channel and workspace with the Claude Tag API (beta, Claude Enterprise only). Clear `enabled` on each workspace and unapproved channel that stores `true`.